Scheduled tasks and background work in Claude Desktop halt if the app closes for an administrator-installed update and stays closed, and they resume only after a user opens it. A Windows device can end up this way because Claude may not reopen there, and other signed-in users can lose running tasks too. A Mac outside third-party (3P) deployments gets a close rather than a restart when its keychain is locked and the device is locked or idle. These are side effects of turning on `installedUpdateEnforcementEnabled`, which works with auto-updates blocked.